**Does Claude Code have to run my build to notice type errors it made?**

*I assumed Claude only finds out it broke my TypeScript when I run the build and paste the output back. Is that right?*

Not if a code intelligence plugin's language server is running. Such a plugin links Claude Code to a language server, for example `typescript-lsp` with the `typescript-language-server` binary. Whenever Claude edits or writes a file that the server handles, Claude receives the errors and warnings the server reports. A type error, a missing import, or a syntax error that Claude itself introduced becomes visible to it with no compiler run.

This covers only files the server handles, and it doesn't apply in cloud sessions, where Claude Code doesn't start plugin language servers.